**Migration guide: replacing a static token with a signed-JWT credential in Claude Tag**

Suppose a Bundle reaches `crm.example.com` with a `bearer` credential, which adds fixed HTTP headers to Claude's requests, and the team wants `oauth2_jwt_bearer` instead. These steps use the Claude Tag API (beta, Claude Enterprise organizations only) and the Python SDK.

**1. Rule out an update.** Any `auth` object in an update has to carry the credential's existing `type`, and that type is fixed. Switching types means deleting one credential and adding another.

**2. Delete the old credential first.** Send `DELETE /credentials/{credential_id}` under `https://api.anthropic.com/v1/organizations/claude_tag/bundles/{bundle_id}`. Adding first would return `409`, because a Bundle can't hold two credentials with identical hosts and path prefixes, in whatever order, when the other isn't read-only. A `409` also comes back if a read-only credential in the Bundle, one the API can read but not change, covers the host, regardless of paths.

**3. Add the replacement.** The Bundle ID goes first:

```python
from pathlib import Path
import anthropic

client = anthropic.Anthropic()

credential = client.beta.organization.claude_tag.bundles.credentials.create(
    "capp_011CZkZjLP1cWxj5EtMmdgbq",
    display_name="Customer records",
    allowed_hosts=["crm.example.com"],
    auth={
        "type": "oauth2_jwt_bearer",
        "private_key": Path("private-key.pem").read_text(),
        "token_endpoint": "https://login.example.com/oauth2/token",
        "issuer": "crm-client",
        "audience": "https://login.example.com",
    },
)

print(credential.id)
```

**4. Check the host list.** `login.example.com` is absent from `allowed_hosts` on purpose: the token request comes from Claude Tag, not from Claude. One exception to watch is a token response that includes `instance_url`, as Salesforce's does. The access token then goes solely to that URL's host, which must appear in `allowed_hosts`, or the token reaches no request at all.